Before letting an AI assistant touch his startup's cloud resources, a cautious CTO named Tobias wants to know which changes it will make unprompted and which it will check with him first.

For the Turf plugin, an infrastructure-as-code tool used from Claude Code, the Claude marketplace listing draws the line by risk. By default, Claude applies a low-risk plan itself. For any other plan, and for a destroy, which tears infrastructure down, Claude asks the user before going ahead. A plan here is the set of changes Turf would make to the infrastructure.

That behavior is a default and can be altered. The listing says the user's AGENTS.md or CLAUDE.md file can change it, so if Tobias wants the line drawn elsewhere, either file is where he does it.